A solo general counsel at a hardware startup runs a pre-ship legal check, and the case-law search brings back two thin hits. He wants to know what choices he has at this point.

The launch-review skill in Anthropic's product-legal plugin (claude-for-legal repository) gives Claude a script for thin research coverage. Claude is to say: "The search returned [N] results from [tool]. Coverage appears thin for [regime / topic]." It then offers four options:

1. Broaden the search query.
2. Try a different research tool.
3. Search the web, with results tagged `[web search — verify]` and checked against the issuing authority before anyone relies on them.
4. Flag the point as unverified and stop.

The message ends by asking which option he would like. The skill assigns that choice to a lawyer, who decides whether lower-confidence sources are acceptable.